Prerelease software can shift under an integration, and that applies to Linked billing: as part of the Claude Platform OAuth Beta Service, it may see changes to endpoints, parameters and behavior, and it might not suit production use. On the Claude API, only those requests that include `billing_policy` have to declare the beta, and the header value they use is `user-profiles-billing-2026-10-01`.